**Our screen sharing code in a Windows app built on the Zoom Video SDK logged 6003, and I honestly have no idea how to read it. Is there a list of sharing errors?**

There is, and 6003 is `ZoomVideoSDKErrors_Session_Share_You_Are_Not_Sharing`. The Windows API reference in the partner-built Zoom plugin (anthropics/knowledge-work-plugins) lists five share errors in the `ZoomVideoSDKErrors` enum, numbered 6001 to 6005. They cover a share error (6001), a share module that is not ready (6002), not sharing (6003), an unsupported share type (6004) and an internal share error (6005). The exact identifiers are:

```cpp
// Share errors
ZoomVideoSDKErrors_Session_Share_Error = 6001,
ZoomVideoSDKErrors_Session_Share_Module_Not_Ready = 6002,
ZoomVideoSDKErrors_Session_Share_You_Are_Not_Sharing = 6003,
ZoomVideoSDKErrors_Session_Share_Type_Is_Not_Support = 6004,
ZoomVideoSDKErrors_Session_Share_Internal_Error = 6005,
```